`items.inference_data_privacy.transcripts_storage` is a read-only attribute of the `anthropic_beta_workspaces` data source in the Anthropic Terraform provider. It shows where copies of a Workspace's transcripts and its cases go, where cases are Anthropic's safety findings about those transcripts. Its nested attributes are `external`, `internal` and `none`. A recent change may not have taken effect yet. The attribute has a value only if the corresponding feature is enabled, and Terraform reads it only with `efs-2026-10-01` in `betas`.